Rewriting the comment on a Security posture attestation takes a new save, and that save looks no different from any other save that keeps the same value. A reader of the resulting entry cannot see what the comment says or whether one is attached, because both are left out of the record. This limit applies to `org_security_control_attestation_updated` activities in the Activity Feed of Anthropic's Compliance API.